To get from a peer-implied enterprise value to a price per share, two operations are needed: take off net debt to find implied equity value, then divide by the share count. With invented numbers, $7,590M implied by the median peer multiple less $450M of net debt leaves $7,140M, and 100M shares turn that into $71.40 each. Claude is directed to perform this conversion in the comparable-companies analysis of Task 3 (Valuation Analysis) of the initiating-coverage skill, found in the anthropics/financial-services GitHub repository.